An infrastructure lead at a software distributor assumes that nothing new is needed for the next Claude rollout, since staff already use claude.ai in their browsers. A colleague asks where delegated tasks will actually execute, and he realizes he does not know.

For Claude Cowork on Enterprise plans, it depends on how members reach it:

- **Cowork as a separate option:** it runs locally by default on each user's machine, with code execution sandboxed in a kernel-isolated environment. Its infrastructure requirements therefore differ from those of claude.ai.
- **Web and mobile:** Cowork sessions run in Anthropic's cloud.
- **The unified Claude experience**, which brings Chat and Cowork together: work that needs to run code or use files runs in Anthropic's cloud.

Because his staff will use Cowork as a separate option, he needs to verify that the fleet and network can support it.